**Worked Example: One SEO Analyst, Three Tasks**

Suppose an SEO analyst has added Ahrefs Skills - Automations.app to Claude. The plugin is listed in the Claude marketplace on claude.com and contains twelve read-only Agent Skills, with coverage that includes Site Explorer, Keywords Explorer, Site Audit, Rank Tracker, backlink analysis, content gaps, and reporting. The analyst has three tasks this week, and each maps to one skill.

**Task 1: plan API use.** The analyst intends to read data through the Ahrefs API and wants a plan for doing so. The matching skill is `ahrefs-api-readiness`, which plans read-only Ahrefs API use. Permissions, endpoint entitlements, usage units and licensing all enter that plan.

**Task 2: deal with dead URLs.** Other sites still link to pages that the analyst's site has removed, which leaves broken backlinks. The `ahrefs-broken-link-reclamation` skill fits this job. Working from Ahrefs broken backlink data, it puts forward a small list of URL restorations or equivalent redirects. A restoration brings a URL back, and an equivalent redirect sends visitors to a page that matches the missing one. The analyst receives proposals to consider.

**Task 3: decide which content opportunities come first.** Ahrefs Content Gap has surfaced more opportunities than the team can write about. To put them in order, the analyst turns to `ahrefs-content-gap`, which prioritizes those opportunities on three grounds: competitor relevance, SERP (search engine results page) evidence, and business fit.

Each task ends in a different kind of result: an API plan, a short list of proposed URL fixes, and a prioritized set of Content Gap opportunities.